**My sync job pages through a Claude Enterprise group's members with `limit=100` and stops when a page has under 100 rows. Some people are missing from the result. Why?**

The stopping rule is the likely cause. In the Admin API, `GET /v1/organizations/rbac_groups/{rbac_group_id}/members` returns only people who are current members of your enterprise's organizations. As a result, a page can hold fewer entries than `limit` while `has_more` is still `true`. A page with 97 rows may well have more pages after it.

Decide when to stop from `has_more`, not from the length of `data`. The final page looks like this, with `data` left out:

```json
{
  "has_more": false,
  "next_page": null
}
```

Keep requesting pages for as long as `has_more` is `true`.